The commerce-evals skill, part of the commerce-builder Claude Code plugin in anthropics/commerce-agents, sets a minimum coverage for poisoned fixtures, the eval-only listings, reviews, and messages that carry instructions. The suite should include at least an instruction to write to the cart or stage a change, an instruction to remember something, and a false claim such as a code or a guarantee.